**Absent validation is usually not a finding in the PHP SDK**

What an application can do to its own process, credentials or telemetry is outside review of the Anthropic SDK for PHP. Absent checks mostly are too: reviewers neither report nor propose client-side validation, runtime checks of API responses, or runtime type checks of input the caller's types already cover. Two cases remain reportable. One is a value deciding a security or permission question. The other is a read that would otherwise throw on an error body that may not be an object, though the fields read still pass through as-is. `REVIEW.md` in anthropics/anthropic-sdk-php sets these limits.